**Once I set a role in `execution_identity` on my Bedrock agent, every session is locked to that role, correct?**

No. On the `anthropic_beta_bedrock_agent` resource in the Anthropic Terraform provider, which manages a Claude Managed Agents agent on Amazon Bedrock, the `execution_identity` role acts as a fallback. A session can take it when its create-session request names no role. It places no limit on which roles the agent's sessions use, because a create-session request is free to name another role.

There is a second mix-up to avoid. The IAM role in `execution_identity` is not the execution role of the session's sandbox, so don't read it as the setting for what role the sandbox runs under.